To get Claude's small business skills into Claude Code, a user first registers Anthropic's marketplace repository and then installs the plugin by name:

```bash
claude plugin marketplace add anthropics/knowledge-work-plugins
claude plugin install small-business@knowledge-work-plugins
```

Someone working in Cowork takes a different route and gets the same plugin from claude.com/plugins. Either path ends with Anthropic's Small Business plugin installed, the one titled "Small Business — Your AI Business Assistant".